**Security-guidance plugin seems quiet in my scratch folder. Broken?**

*I'm new to Claude Code. I installed the plugin and worked in a plain directory with no version control. I saw a warning about one edit, but no review at the end of the turn and no error.*

That is expected behavior. Two of the security-guidance plugin's layers, the end-of-turn review and the commit review, work by diffing against git state. They need the directory you work in to be a git repository, and outside one they skip silently, which explains why no error appeared. The warning you saw came from the per-edit pattern check, which scans what Claude writes to a file for risky patterns and works in any directory. Work inside a git repository to get the other two reviews.